Tokens from the `azure` credential supplier are issued to the self-hosted Claude Managed Agents server's own Azure identity. You set that identity up the same way as for Microsoft Entra ID under the Microsoft Foundry provider. The Entra ID token that reaches your model gateway names that identity, and no person appears in it. For a gateway that must know which person is calling, choose `supplier: oauth_exchange`.